**"Already at the latest version" after pushing a Claude Code plugin fix**

*I pushed three commits to my plugin yesterday, but a teammate's update command claims nothing is new. Did my push fail?*

Check `version` in your `plugin.json` first. When a Claude Code plugin sets `version` and you push commits without changing it, users who added your marketplace from its repository keep the old copy. For them, `claude plugin update` prints:

```
<name> is already at the latest version (1.0.0).
```

To get the changes to your teammate, increment `version` and push again, and keep incrementing it on every release. The alternative is to omit `version` altogether in a git-hosted marketplace, in which case Claude Code uses the commit SHA instead. Checking the version belongs in your routine before each release.